An investment firm that wants to know how far its use of Claude has progressed, and what the next step requires, can place itself on a scale of four levels. The scale begins with individual tasks, continues through team workflows and then department KPIs (key performance indicators), and ends with core business processes. Anthropic calls this progression the AI maturity curve and presents it in the guide "The AI Investment Firm".